# How to Fetch a User Profile from the Claude API with curl

This procedure reads one user profile, the Claude API's record of an entity that your platform serves, and identifies the parts of the response.

**Step 1: Set two shell variables.** Put the profile's ID in `USER_PROFILE_ID` and your API key in `ANTHROPIC_API_KEY`.

**Step 2: Call the Get User Profile endpoint.**

```bash
curl https://api.anthropic.com/v1/user_profiles/$USER_PROFILE_ID \
    -H 'anthropic-version: 2026-10-21' \
    -H "Authorization: Bearer $ANTHROPIC_API_KEY"
```

The endpoint accepts two optional string headers, `anthropic-version` and `anthropic-workspace-id`. This call sends the first and omits the second. The key goes in the `Authorization` header as a bearer token.

**Step 3: Read the top level.** The endpoint returns a `UserProfile` object. A sample 200 response has eleven top-level fields: `id`, `access_type`, `created_at`, `enforcement_actions`, `enforcement_status`, `external_user_details`, `metadata`, `name`, `programs`, `type` and `updated_at`. In that sample, `type` is `"user_profile"`, `access_type` is `"application"`, `enforcement_status` is `"unrestricted"`, and `enforcement_actions` is an empty array.

**Step 4: Open `external_user_details`.** The sample's nested object looks like this:

```json
"external_user_details": {
  "account_status": "active",
  "country": "US",
  "email_hash": null,
  "entity_type": "business",
  "name_hash": null,
  "onboarded_at": "2024-11-02T08:15:00Z",
  "reference_id": "user_12345"
}
```

Seven fields appear there. Four hold plain strings (`account_status`, `country`, `entity_type` and `reference_id`), `onboarded_at` holds a timestamp, and both `email_hash` and `name_hash` are null in this sample. These values belong to one example profile, so a profile of your own will show whatever details are stored for it.